**Which `--plugin-dir` value failed?**

Passing more than one `--plugin-dir` value to a non-interactive Claude Code run (`claude -p`) raises a question if one directory or archive fails to load: which of them was it? From Claude Code v2.1.283 onward, the `system/init` event in the `stream-json` output answers this. The failed item's entry in `plugin_errors` carries its resolved absolute location in a field named `path`, which a script can match to the values it supplied.